**Extra round trips vs. token savings: is PTC worth it?**

*Our tools return huge records full of metadata. Does an additional request or two cancel the benefit?*

According to the Claude Cookbook's tutorial on Programmatic Tool Calling (PTC), published November 24, 2025, it does not. PTC means that Claude writes code to call tools in the code execution environment and can strip irrelevant data before it reaches the context window. The tutorial concludes that PTC's token efficiency gains far outweigh its minimal increase in round trips compared with traditional tool calling, especially with large, metadata-rich datasets like yours. Its expense example on `claude-sonnet-4-6` shows the scale: traditional tool calling used 110,473 tokens and PTC used 15,919, an 85.6% reduction, while elapsed time was nearly equal at 35.38 and 34.88 seconds.